**Walkthrough: what happens to an alert in CLUE Triage**

CLUE Triage is the part of Anthropic's CLUE (Claude Looks Up Evidence) security platform that handles alerts before any human analyst looks at them.

**Step 1: The alert arrives alone.** A failed login attempt, an unusual API call or a configuration change comes in as an isolated signal. Without context, such an event is just noise.

**Step 2: Claude enriches it.** Using tools, Claude pulls context from across Anthropic's systems, including Slack messages, internal documentation, code repositories and data warehouses. It can check Slack to see whether the team discussed planned maintenance, query the data warehouse to understand baseline behavior, and examine a code repository to learn what a service actually does. Useful context includes who the user is, what they were working on, and whether the activity matches patterns from their team.

**Step 3: Claude assigns a disposition.** The alert is labeled false positive, true positive, malicious, or expected behavior.

**Step 4: Claude scores its confidence.** Each alert carries a confidence score so that analysts know where to direct their attention.

Anthropic regards step 2 as CLUE's real differentiator, because the direct tool connections give Claude institutional knowledge that external security platforms would never be able to access. Jackie Bow, who leads the Detection Platform Engineering team that built CLUE, put it this way: "That internal context is the missing piece that really helps alerts be contextualized for your environment."

Anthropic reported two results. False positives, roughly one in three alerts before CLUE Triage, fell to 7%. Coverage widened as well: lower-confidence signals used to go unexamined for lack of time, whereas CLUE Triage now enriches every incoming alert and batch processing takes on thousands of signals that were once dashboard noise.